**Q: If our telemetry collector goes down for an hour, will Claude Desktop on 3P stop working or throw errors at everyone?**

Neither, with one exception. When your OpenTelemetry collector refuses requests or can't be reached, Claude Desktop on third-party (3P) keeps working and drops the affected telemetry batches, so expect a gap in your exported data.

The app shows no error for this in general. The exception is a user who sends a rating of one of Claude's replies (**Good response** or **Bad response**, available in Claude Desktop 20.3155.0 or later). That user does see an error, because ratings go to your collector and the rating fails.

Since the failure is otherwise silent, use the collector's own request logs to confirm that data is arriving.